Beta headers are what enable the features of Claude Managed Agents, because the product is in beta. The Anthropic SDK sets the required ones, `managed-agents-2026-04-01` and `agent-memory-2026-07-22`, on its own, so SDK users normally write no header code. The exception is a `client.beta.files.list` call filtered by `scope_id`, where the developer passes the header by hand (TypeScript-style syntax):

```typescript
client.beta.files.list({scope_id: session.id, betas: ["managed-agents-2026-04-01"]})
```